**Supplying context to a sales agent**

What seat-based pricing covers and when billing cycles run are examples of the knowledge and context that Anthropic's team gave Claude for its buying agent. The team arrived at this approach by trying prompts that differed in length, complexity and structure. Carl Johnson of Anthropic reasoned in his September 2026 article that current models are able to take a complex, nuanced goal and work backwards from it. He named the resulting lesson with the maxim "less is more".